Time savings from chatting with an AI stop when the scientist walks away, because each step needs their direction. Getting past that limit involves delegating an entire workflow and having a way to judge whether its output is trustworthy. A tested skill and a weekly reporting agent are what learners take away from practicing this in "Learn to work agentically," part of Claude Academy's beta course AI Fluency for Scientists.